The Pliant connector for Claude, listed in the Claude marketplace for the Pliant corporate card and spend management platform, includes tools for cards and approvals. Among them are `approve_card_request`, `approve_limit_change_request`, `assign_card_project`, `assign_card_team` and `claim_card_copilot`. According to the listing, card requests and limit changes follow the approval rules of the user's organization.